Nkechi, a junior lawyer, is looking at a supplier package with two attachments: one about how the supplier processes data and one promising uptime. She expects each attachment to need a review tool of its own.

The routing table of the `/commercial-legal:review` skill, in Anthropic's Commercial Counsel plugin, handles both as notes for existing skills. A title containing Data Processing Addendum, DPA or Data Processing Agreement is noted for the data protection section of vendor-agreement-review, and this applies whether the DPA is an exhibit or a standalone document. A Service Level Agreement (SLA) that appears as an exhibit is noted for the SLA section of saas-msa-review. So Nkechi's data attachment is picked up inside the vendor review, and her uptime attachment inside the SaaS review.